**Could a typo in the connector URL show up in our tunnel logs? We use an MCP tunnel in Claude Enterprise and I'm not sure I entered the path right.**

It can. A `404` in the log of the tunnel's proxy (`mcp-proxy`) can mean that the path in the connector URL is wrong, so compare the path you entered with the one your MCP server expects.

This belongs to the routing step, the third point of failure, checked after the tunnel client's connection to Anthropic and the TLS handshake. At that step the proxy logs one of two things: `request completed` with your MCP server's status, or a proxy error. If you see a `421` or a redirect instead of a `404`, look it up under the proxy errors, which cover both.